**Q: We collect Claude Code telemetry across the team. Can we see when hooks produce too much output, and which hook is the one that's hanging on prompt submit?**

Claude Code 2.1.280 (September 22, 2026) addressed both. For output, it extended the `hook_execution_complete` OpenTelemetry event with hook output sizes and with the number of oversized outputs that were saved to a file, so that event is the one to watch. For slow hooks, the release improved the timeout notice for UserPromptSubmit hooks, along with the debug log, so that both name the hook command that timed out.